**Is there a special retrieval protocol or vector index behind Agent Skills? I want to understand what Claude does mechanically.**

The mechanism is plain files and a shell. Agent Skills run in a code execution environment in which Claude has filesystem access, bash commands and the ability to execute code. Each Skill is a directory on a virtual machine, and Claude works with it using the same bash commands you would use to move around files on your own computer. Loading the instructions of a custom `pdf-processing` Skill looks like this:

```bash
cat pdf-processing/SKILL.md
```

On the Messages API, this is why a request that uses Skills includes the code execution tool: the Skills run inside that tool's container.